Roughly 125,000 tokens is what a 500 kB research paper PDF typically occupies once Claude retrieves it, or about $0.25 at Claude Sonnet 5.6's base input price of $2 per million tokens. A large 100 kB documentation page takes around 25,000 tokens (about $0.05 at that rate), and an average 10 kB webpage around 2,500 (about half a cent). These are the typical usage figures for the web fetch tool on the Claude API.